OpusClip is an AI video clipping platform whose B2B revenue team builds its go-to-market workflows with Claude Code. In Anthropic's Claude Code case study of the company, OpusClip said its next step was to move from on-demand workflows to proactive ones. On-demand workflows wait for a trigger, such as a slash command like /renewal-analysis or a scheduled report. The proactive version OpusClip described consists of agents that flag risks and surface insights continuously.